Restoration and remodeling professionals who want to produce an estimate by describing a job in ordinary language can do so through Claude. They say what work needs to be done, and the estimate is built and refined from that description. The connection that makes this possible links Claude to Verisk's XactRestore, and it appears in the Claude marketplace as the plugin named Verisk XactRestore.